**`tool_use_id` in Claude Code telemetry**

`tool_use_id` is the attribute that ties Claude Code's OpenTelemetry tool events to its trace spans. It appears on the `tool_decision` event, on the `tool_result` event, and on the `claude_code.tool` span that distributed tracing (beta) records for a tool call. Joining on it pairs either event with the matching span. The value is the `id` of the model's `tool_use` block, or an ID that Claude Code generates for a call from code in Code Mode. Hook payloads carry the same value.